**Asking a subagent a follow-up question (Claude Agent SDK)**

Suppose an `endpoint-finder` subagent has cataloged the API endpoints in a codebase, and you now want the three most complex ones. That question needs context from the first run, meaning the previous tool calls, their results, and the reasoning behind them. The Claude Agent SDK preserves all of this when you resume the subagent. A resumed subagent picks up with its whole conversation history rather than starting fresh.